A backend engineer's company routes Claude Code through a gateway whose model accepts fewer output tokens than Claude Code asks for. On one version his requests recovered from a `max_tokens` error by themselves. On version 2.1.329 they no longer do.

The history runs across three releases. Version 2.1.326 had an automatic retry at the limit named in a `max_tokens` error. Claude Code 2.1.329 removed that retry. Its advice for anyone behind a gateway whose model takes fewer output tokens was to set the environment variable `CLAUDE_CODE_MAX_OUTPUT_TOKENS` to that limit, the one named in the error.

The removal was undone in the following version. Version 2.1.330 reverted it, bringing back the automatic retry when `max_tokens` exceeds a model's or gateway's limit.